An immunology research associate finds that experiments fill every hour, and reading, planning and talks with her mentor happen only by accident. How often should each of them come around?

Anthropic's bio-research plugin gives a recommended schedule in Phase 2 of its Decision Tree Navigation skill, which assigns a frequency to each of four altitude levels, or widths of view on a project:

- **Daily:** Level 1 work, meaning experiments, coding and analysis.
- **Weekly:** Level 2 evaluation of what was learned and what to do next, for 1-2 hours, ideally on Friday afternoon.
- **Monthly:** Level 3 field review, by reading new papers and attending seminars.
- **Quarterly:** Level 4 career check-in with a mentor.

A fixed rhythm addresses one of the failure modes that the skill names, which is switching levels randomly instead of deliberately.